Extended thinking, the deprecated Claude API feature that sets a thinking budget with `budget_tokens`, lists five supported models: `claude-mythos-preview`, `claude-haiku-4-5-20251001`, `claude-opus-4-6`, `claude-sonnet-4-6`, and `claude-opus-4-5-20251101`. On the Claude API's Messages API, its status is available for Claude Mythos Preview, Claude Opus 4.5 and Claude Haiku 4.5, and deprecated for Claude Opus 4.6 and Claude Sonnet 4.6. Claude 4.7 and later models do not support it.